**Q: Our Claude Managed Agents shopping assistant saved the wrong jacket size for a customer. Do I have to delete the whole memory store and start over?**

No, you can fix just that file. Everything the agent writes to a memory store is a regular memory document that your application can read, edit or delete through the API. In the Anthropic Python SDK, `client.beta.memory_stores.memories.update(...)` corrects a file that the agent got wrong.

To find the mistake, list the contents first, where `store` is the customer's memory store:

```python
page = client.beta.memory_stores.memories.list(store.id, view="full")
```

The `view="full"` option includes file content in the response. Every write to the store is recorded as an immutable version, which `client.beta.memory_stores.memory_versions.list(...)` lets you review. Memory stores are in the Claude Managed Agents public beta, and the API may change.